A general-purpose assistant built on Claude Managed Agents might someday be asked to look something up, but that possibility is not a reason to give it the web. Open-ended jobs keep web access off, with a note to the user on how to turn it on. An agent whose described task is researching web pages is a different case. Only for such a job is `enabled` set to true on the `web_fetch` or `web_search` tool.